sec-default, Claude Code's security mod for organizations, continues `prompt.section`, `prompt.context`, `prompt.attachment`, `skill.prompt` and `attribution.text` past the user tier that holds a person's plugins. At those events, such a plugin cannot reword managed CLAUDE.md, rules, policy skills or what the engine injects for the model beside them. It does keep `prompt.submit` and its additive context. The variables that turn off CLAUDE.md loading are not covered: a person's plugin or settings can set `CLAUDE_CODE_DISABLE_CLAUDE_MDS` or `CLAUDE_CODE_SAFE_MODE`, their settings alone can set `CLAUDE_CODE_SIMPLE`, and then no CLAUDE.md loads, the managed one included.